**Q: Video performance in my Zoom Video SDK Windows app is bad. I convert the YUV frames right on the UI thread, but that shouldn't matter much, should it?**

It does matter. The Zoom plugin's video-sdk/windows skill, part of a partner-built plugin in `anthropics/knowledge-work-plugins`, names YUV conversion on the UI thread as the cause of poor video performance. YUV420 is the format in which the Zoom Video SDK for Windows provides raw video frames.

Two fixes are offered. One is to use the Canvas API, where a user's video canvas is subscribed to a window with `subscribeWithView`. The other is to keep doing the conversion but move it off the UI thread and onto a worker thread.